Some layouts are clear in a designer's mind yet hard to put into a prompt. For that situation, Anthropic product designer Nate Parrott suggests skipping the wording altogether, drawing the arrangement on paper, and uploading a photo of it for Claude to work from. The tip is one of ten best practices he published in July 2026 for Claude Design, Anthropic's tool for collaborating with Claude on visuals such as prototypes and slide decks.